The treasurer of a community theater has to tell the board why she wants to link the group's bank to Claude. She needs to state the expected benefits accurately and say who is promising them.

Her theater banks with Grasshopper Bank, so the relevant item is the Grasshopper Bank connector, an MCP server that connects Claude to banking data. Its listing in the Claude marketplace on claude.com makes three claims in one sentence: "Accelerate routine analysis, support financial decisions, and unlock deeper visibility into your banking operations." She can report these as the listing's own description of the connector: faster routine analysis, support for decisions about money, and a deeper view of banking operations. The same listing says that the work happens through natural language, such as querying balances or analyzing spending patterns.